An engineering lead wrote a script that prints the team's naming conventions into every Claude Code session, along with the current branch and yesterday's CI results. It works, but she wonders whether all of it belongs there.

Her script is a hook returning `additionalContext`, which is meant for facts about the present environment or the operation that just ran:

- Environment state, such as the branch, deployment target or active feature flags.
- Conditional project rules, such as which test command fits the file just edited or which directories are read-only in this worktree.
- External data, such as assigned issues, recent CI results or content from an internal service.

The branch and CI results qualify. The naming conventions never change, so CLAUDE.md is the better home: it loads without running a script and is the standard place for static project conventions.